**`BetaComplianceReviewDetermination`**

`BetaComplianceReviewDetermination` is a type in the Claude platform's beta Compliance API that holds a conclusion on flagged messages, the messages that make up a review case from Anthropic. It has two values. `"violation"` means that the messages violated a policy, and `"no_violation"` means that the messages violated no policy.

```
BetaComplianceReviewDetermination = "violation" or "no_violation"
```